The engineers behind an online course's homework helper spent a quarter making sure each request only adds to the previous one, so the prompt cache stays warm. Now they are adopting Claude Mythos 5.1 and wonder whether keeping its reasoning intact means another round of rework.

It should not. Claude Mythos 5.1 has preserved thinking, under which the Claude API checks each replayed `thinking` block against the system prompt, tools and messages recorded in its `signature`. The discipline this demands is very nearly the same as prompt caching's: most edits that invalidate thinking also restart the prompt cache. A harness that is already append-only for caching pays nothing extra for preserved thinking.

The overlap also helps teams starting from the other side, since removing an edit for the sake of thinking usually improves cache hits as well.